**Q: Which values go in `severity` and `code` on a FHIR error issue?**

FHIR reports errors in the OperationOutcome resource, and the resource examples reference in the `fhir-developer` skill of Anthropic's Claude for Healthcare plugin lists values for both fields of an `issue` entry.

It gives four severity values: `fatal`, `error`, `warning` and `information`.

It gives nine code values: `invalid`, `required`, `value`, `not-found`, `conflict`, `exception`, `processing`, `security` and `business-rule`.

The reference's examples combine one of each, such as severity `error` with code `required` when an Observation lacks its status:

```json
{"severity": "error", "code": "required", "diagnostics": "Observation.status is required", "expression": ["Observation.status"]}
```